**Assertions that pass with the skill and fail without it**

In an Agent Skill evaluation, each test case runs once with the skill and once without it as a baseline, and the outputs are graded against assertions, which are verifiable statements about the output. Assertions that pass with the skill but fail without it mark the places where the skill clearly adds value. Study them rather than only counting them. The aim is to understand why the result changed, meaning which of the skill's instructions or scripts made the difference.